**A wait call with company isn't held**

A wait call (Claude's call to the `wait` tool for async tools on the Claude API) can share a response with another call. In that case, answer it without holding, that is, without leaving it unanswered for a time. All of a response's calls get their answers in a single message, so a delay on `wait` would postpone the other tool's first result. The rule also covers a server tool call or an MCP connector call that has no result.